**Choosing between the two resource notifications in MCP 2026-07-28**

The Model Context Protocol (MCP) 2026-07-28 specification has two server-to-client notifications about resources. Their names look alike, but they answer different questions, and a client opts in to each with a different field of its `subscriptions/listen` request.

| What the client needs to know | Notification | Opt-in field |
|---|---|---|
| The list of readable resources changed | `notifications/resources/list_changed` | `resourcesListChanged` |
| A particular resource changed | `notifications/resources/updated` | `resourceSubscriptions` |

**Pick `resourcesListChanged` when the client tracks which resources exist.** A client that shows a resource picker wants `ResourceListChangedNotification`. This notification is optional, and a server delivers it on the `subscriptions/listen` stream only after the client requested it with that filter field.

**Pick `resourceSubscriptions` when the client holds content that can go stale.** A client that has read a source file wants `ResourceUpdatedNotification`, which signals that the resource may need to be read again. The server sends it only for resources the client opted in to.

An update names the resource that changed:

```json
{
  "jsonrpc": "2.0",
  "method": "notifications/resources/updated",
  "params": {
    "_meta": {
      "io.modelcontextprotocol/subscriptionId": "listen-1"
    },
    "uri": "file:///project/src/main.rs"
  }
}
```

The params type is `ResourceUpdatedNotificationParams`. Its `uri` string is required, and its `_meta` field (`NotificationMetaObject`) is optional. One caution applies to `uri`: it might identify a sub-resource of the resource the client subscribed to, so it will not always match the subscribed URI.